A podcast producer, Nadia, records her interviews on Zoom and is tired of fetching each file by hand. She asks a developer friend for something that reacts when a recording is available and saves it without her involvement.

This is an event-driven integration, built on webhooks, which are real-time event notifications from Zoom. The `build-zoom-rest-api-app` skill in the partner-built Zoom plugin (Anthropic's knowledge-work-plugins repository) offers two examples for this kind of work.

The first is the Webhook Server, at `examples/webhook-server.md`, an Express.js server with CRC validation. The second is the Recording Pipeline, at `examples/recording-pipeline.md`, which automatically downloads recordings via webhook events.

Nadia's request matches the Recording Pipeline directly. Since that pipeline runs on webhook events, her friend also reads the Webhook Server example to see how an Express.js server for those events, including CRC validation, is put together.